**How to answer Claude's clarifying questions in the Python Claude Agent SDK**

This walkthrough builds a read-only agent that can still ask the user which approach to take. Claude asks by calling the `AskUserQuestion` tool, and your `can_use_tool` callback supplies the reply.

**1. Branch on the tool name.** The callback receives approval requests as well as questions, so route them separately. Both `handle_clarifying_questions` and `prompt_for_approval` are functions that you write.

```python
async def can_use_tool(tool_name: str, input_data: dict, context):
    if tool_name == "AskUserQuestion":
        return await handle_clarifying_questions(input_data)
    return await prompt_for_approval(tool_name, input_data)
```

**2. Collect selections and build `answers`.** For each entry in the input's `questions` array, use the `question` text as the key and the chosen option's `label` as the value. A user who picks the option labeled "Summary" for "How should I format the output?" produces the pair `"How should I format the output?": "Summary"`.

**3. Return an allow result.** The `updated_input` holds the original questions together with the answers. In this sketch, `ask_user` stands in for your own prompt UI and returns the selected label or labels.

```python
async def handle_clarifying_questions(input_data):
    answers = {}
    for q in input_data.get("questions", []):
        answers[q["question"]] = await ask_user(q["question"], q["options"])
    return PermissionResultAllow(
        updated_input={
            "questions": input_data.get("questions", []),
            "answers": answers,
        }
    )
```

**4. Run the query.** List `AskUserQuestion` beside the three read-only tools and pass the callback.

```python
async for message in query(
    prompt="Analyze this codebase",
    options=ClaudeAgentOptions(
        tools=["Read", "Glob", "Grep", "AskUserQuestion"],
        can_use_tool=can_use_tool,
    ),
):
    print(message)
```